You are responsible for the beta header when you attach an Amazon S3 bucket to a workspace, or detach it, as customer-owned storage under Enterprise Frontier Safeguards (EFS, beta). These are workspace requests that set `inference_data_privacy`, and neither the `ant` CLI nor the Anthropic SDKs (Python, TypeScript, and C# among them) send `anthropic-beta: efs-2026-10-01` on them unprompted. In SDK code, hand the value `efs-2026-10-01` to the call. On the command line, give it to the `--beta` option.